**Q: I've managed ordered allow/deny lists before. When two @Claude identity profiles both apply to a session and both have network rules, I'd expect one combined list with first match winning. Correct?**

Correct. When several identity profiles apply to the same @Claude session, their network rules are merged into a single ordered list, and the first matching rule wins for each request. The `config-guide` skill of the `claude-tag-troubleshoot` plugin describes it this way.

An identity profile is a named, reusable bundle of policy, and its rules are allow/deny entries for outbound network access, matched on host, path, and port. If an allow entry and a deny entry both match a request, the one that comes earlier in the merged list decides.